An IT director at a garden supply retailer has just finished a trial. He has a spreadsheet of results but cannot explain why one team loved the tool and another ignored it.

Anthropic's Enterprise AI Transformation Guide for Retail recommends a post-mortem, an examination of what unfolded and why, once each pilot concludes. It covers quantitative results and also qualitative insights: unexpected benefits users discovered, friction points that emerged in practice, and workarounds teams invented when the technology did not quite fit their workflow.

The technical review probes system reliability, integration challenges, data quality surprises and infrastructure needs that appeared only under real-world conditions. On adoption, the guide says "detective work" is required to learn why some teams embraced the technology while others quietly resisted. It advises documenting these learnings systematically, because they become the foundation for scaling successful pilots.